# Troubleshooting: an MCP parameter rule in Claude Code doesn't behave as expected

A parameter rule has the form `mcp__<server>__<tool>(param:value)` and applies to calls to one MCP tool according to a parameter's value.

**The rule does nothing at all.** Check your version first, because settings files support MCP parameter rules only from Claude Code v2.1.352. Then run `claude doctor`, or read the invalid-settings dialog that appears when an interactive session starts; both list rules that were skipped. Claude Code skips these when it loads the file:

- a rule for an entire server, such as `mcp__github(repo:x)`
- a rule for a tool pattern, such as `mcp__github__*(repo:x)`
- an MCP allow rule with parentheses

A valid rule names one tool and a parameter.

**The rule loads but never matches.** The names or value may differ from what Claude sends. Run `claude -p` with a prompt that calls for the tool and with `--output-format stream-json --verbose`, as in this example for the Agent tool:

```bash
claude -p "Use a subagent on Opus to list the test files" --output-format stream-json --verbose
```

Find the `tool_use` block with the tool's `name` and compare its `input` with your rule. Capitalization isn't the cause: deny and ask rules for an MCP parameter ignore letter case in the name and in the value.

**The rule matches a call you didn't expect.** Inspect the parameter's type. When it is a list of strings, numbers or Booleans, one matching element is enough. When it is an object, or a list that contains an object, the deny or ask rule applies and your written value isn't checked.